A DevOps engineer who runs several Claude Code background jobs under WSL was about to write a script to poll for ones whose terminal had silently crashed.

On Linux and WSL, Claude Code already watches for this. Each background session's terminal runs in a host process under the background service, and the service checks every host process every few seconds. When a process has exited but its connection to the service never closed, the service marks the session failed. The reason shows on the session's row in agent view:

```text
terminal host process died — press Enter to restart
```

He only needs to look at agent view and press `Enter` on the failed row; the conversation is saved and resumes. Before v2.1.247, a dead host process could pass every liveness check, so he should be on that version or later.